**Comparing the identifiers under `sources` in `anthropic_beta_claude_tag_slack_workspace`**

In the Anthropic Terraform provider (public beta), the `anthropic_beta_claude_tag_slack_workspace` data source has a read-only `sources` attribute that tells which settings level each setting's value comes from. Four of the levels point to a specific channel or workspace, and they use two styles of identifier. The table shows these levels as they appear under `sources.guest_policy` and `sources.instructions`. Every field is a read-only string.

| Level | Field | What it identifies | Starts with |
|---|---|---|---|
| `slack_channel` | `slack_channel_id` | The channel | `slch_` |
| `slack_parent_channel` | `slack_channel_id` | The parent channel | `slch_` |
| `slack_workspace` | `slack_workspace_id` | The workspace | `slws_` |
| `slack_grid_channel` | `slack.channel_id` | The channel, by Slack's identifier | `C` or `G` |
| `slack_grid_channel` | `slack.workspace_id` | The workspace the channel is in, by Slack's identifier | `T` |

The first two rows share a field name and a prefix. Only the enclosing level shows whether a `slch_` value refers to the channel itself or to the parent channel. The `slack_parent_channel` and `slack_workspace` levels have these same shapes under `sources.environment_id` as well, each with its one string.

The grid channel level differs in structure. Where the other three hold a single string directly, `slack_grid_channel` holds a nested read-only `slack` block with Slack's own identifiers for the channel under another workspace. A `channel_id` there looks like `C0456EFGH`, and a `workspace_id` looks like `T0123ABCD`. A workspace can therefore be named in two ways within `sources`: by `slack_workspace_id` starting with `slws_` at the workspace level, and by `workspace_id` starting with `T` at the grid channel level.